**Claude edited my design system, but the folder on disk looks untouched. Bug?**

*I asked Claude in Claude Desktop on 3P to change our brand blue. It said it was done, yet my folder still has the old value.*

This is expected. In Claude Desktop 20.10192.0 or later, you can ask Claude to change a design system that you added on your computer, from a chat, a task, or a Code session running on that computer. The edit goes to the copy that Claude Desktop keeps. The folder you originally picked stays as it was.

Be careful with **Update** in **Settings > Design systems** afterward. Clicking it and choosing the same folder again overwrites Claude's changes with the folder's files, so the old blue would come back.